An inference profile routes Claude in Amazon Bedrock requests across multiple AWS regions within one geography. Four exist, and each is offered in these regions:

- **US:** `us-east-1`, `us-east-2`, `us-west-1`, `us-west-2`, and `ca-central-1`
- **EU:** `eu-central-1`, `eu-central-2`, `eu-north-1`, `eu-south-1`, `eu-south-2`, `eu-west-1`, `eu-west-2`, and `eu-west-3`
- **JP:** `ap-northeast-1` and `ap-northeast-3`
- **AU:** `ap-southeast-2` and `ap-southeast-4`

Canada (Central) is marked with the US profile.